# Walkthrough: three failed checks on one Google Cloud KMS key

Priya is setting up a customer-managed encryption key (CMEK) for her Claude organization, with the key stored in Google Cloud KMS. She clicks **Verify** in the Claude Console and sees **Connection failed**. A colleague suggests trying the Admin API's validate call, but it runs the same check as **Verify** (as does **Add** on claude.ai), so she looks at the key instead.

**First finding: the grant.** She prints the key's IAM policy:

```bash
gcloud kms keys get-iam-policy <your-key-name> \
  --project=<your-project-id> \
  --location=<region> \
  --keyring=<your-keyring-name>
```

Anthropic's service account has no grant. Her Google Cloud organization enforces domain restricted sharing, an organization policy that blocks the grant to that service account. She gets an exception added and makes the grant.

**Second finding: the label.** The check fails again. The key has the organization label, but she had typed the Anthropic organization ID with capital letters. The value has to be lowercase, so she corrects it.

**Third finding: the version.** The key's primary version had been disabled during earlier testing. A disabled or destroyed primary version fails verification; it must be enabled. Once she enables it, **Verify** succeeds.

**Afterward.** A developer reports that a feature no longer works in the protected workspace. Priya checks the Claude Platform list of features that CMEK turns off before touching the key again (Claude Enterprise has a separate list). If the problem had matched no documented cause, her next step would have been the Anthropic account team.